**A colleague told me we can keep adding certificate authorities to our MCP tunnel in Claude Enterprise as we grow, one per environment. True?**

No. A Claude Enterprise MCP tunnel holds at most two certificate authorities (CAs) at a time. The limit belongs to the tunnel, so it covers all the clusters and hosts that serve it together.

Count what is already there before you expand. Each install of the tunnel stack that uses a setup token adds a CA. An added Docker Compose host adds none, because it uses the first host's server certificate and CA. A CA replacement needs room under the same limit of two, which is why the recommended arrangement for several clusters is to share your own CA between them.